# How to audit group membership in Claude Enterprise

This procedure uses the Admin API to check that the people in your Claude Enterprise groups are the people who should be there. Group endpoints are available only to Claude Enterprise organizations. You need an Enterprise Admin API key with `read:rbac_groups` for the reads and `write:rbac_groups` for the removals.

1. **Take an inventory.** List your groups, and keep three fields for each one: `id`, `name`, and `role_ids`. The `role_ids` tell you which roles the group carries.

2. **Pull the members of sensitive groups.** For every group that carries sensitive roles, request its members and keep paging until you have all of them:

   ```
   GET /v1/organizations/rbac_groups/{rbac_group_id}/members
   ```

3. **Compare.** Match the member emails against the roster in your identity provider, and note anyone who no longer belongs.

4. **Remove the extras.** Send one request for each member who should leave the group:

   ```
   DELETE /v1/organizations/rbac_groups/{rbac_group_id}/members/{user_id}
   ```

5. **Route `scim` groups elsewhere.** A group with `source_type: "scim"` was provisioned by your identity provider, which owns its name and membership. Make the removal in the identity provider.

Single sign-on does not block the first three steps, because Admin API reads work in every single sign-on mode.

An audit may show that the membership is right and the role is too broad. The API can show you what a custom role grants, but it cannot edit the role. That fix is made in claude.ai organization settings.